**Q: Claude Console email login, same laptop for everything. Do I need to enter a code?**

No code is involved in that case. When you request the login email from the Claude Console with "Continue with email" and then click the link on the same device, you are automatically redirected to your logged-in Console account. If you asked for the email on your laptop, open the message titled "Secure link to log in to Claude Console" on that laptop and click the link. The verification code appears when the devices differ, such as requesting the email from a web browser on your computer and clicking the email's button on your phone.